Changing which columns a hillclimb `report.html` shows does not require writing your own adapter, the component that turns run data into hillclimb/v2 state. The built-in one forwards two lists unchanged if it finds them: the graded criteria in `metrics` and the runtime values in `perf_fields`. Write them to `.claude/hillclimb/<flow>/_state.json`.

```json
{ "perf_fields": [{ "id": "in_tokens" }, { "id": "out_tokens" }] }
```